Claude's tool access, as Anthropic's product overview lists it, has five parts. Claude can search the web for current information and connect to apps the user already uses, including interactive MCP apps. It can work with files and folders on the user's desktop. Browser use lets it browse and act on the web through Claude in Chrome and the built-in browser. Computer use lets Claude see and use the screen, and that capability is in beta.